A small number of well-defined hints is one way to annotate Model Context Protocol tools, and a richer vocabulary that can be extended is another. Choosing the right level between them is the granularity question, which the MCP Tool Annotations Interest Group lists as unresolved in its charter. The group may produce recommendations on annotation design, coherence and prioritization, but changes to the specification itself come through the SEP process.